**Two gateways, one issuer. An agent token that self-hosted Claude Managed Agents signed for gateway A shows up at gateway B. What makes B refuse it?**

The `aud` claim does. Each receiver, meaning each MCP server or gateway that checks the agent's signed JWT, requires `aud` to equal its own audience, the `https://` URL that names it in the server's `agent_identity` settings. A token made for A carries A's audience, so B's comparison fails.

B makes three related comparisons as well. `iss` has to equal your issuer URL, such as `https://agents.example.com`. `exp` has to lie in the future. `iat` must not lie in the future. These claim checks come on top of the signature, `typ`, `token_use` and `agent_id` checks, and all of them must hold.